**Test plan: outbound traffic from a Python Playwright driver**

This plan exercises a driver for the browser toolset, which is in beta in Anthropic's Python SDK. The driver's request hook, the function Playwright calls before each request, shares `is_allowed` with the URL policy so that the rules exist once. That function accepts `about:blank` plus `http` and `https` URLs on listed hosts, and it refuses everything else.

```python
# Registered with context.route("**/*", self._guard)
def _guard(self, route):
    if not is_allowed(route.request.url):
        return route.abort("blockedbyclient")
    route.continue_()


def websocket_allowed(url: str) -> bool:
    if url.startswith("wss://"):
        url = "https://" + url[len("wss://"):]
    elif url.startswith("ws://"):
        url = "http://" + url[len("ws://"):]
    return is_allowed(url)
```

**Driver tests**

1. Load an allowed page with an image from an unlisted host. Expect `_guard` to abort the image request.
2. Open a WebSocket. `_guard` won't see the handshake, so confirm that a separate hook does and that it calls `websocket_allowed`. Without the rewrite, `is_allowed()` refuses `ws://` and `wss://` URLs even on listed hosts.
3. Trigger a redirect to an unlisted host. Redirect hops also bypass `_guard`, so check that a hook able to see them refuses this one.
4. Confirm that service workers are blocked, since their requests are invisible to `_guard`.

**Container egress tests**

5. Connect to `169.254.169.254`, the cloud metadata address. Expect a block, and repeat with other link-local and private addresses in both IPv4 and IPv6.
6. Send a DNS query to a server other than the container's resolver. Expect a block.
7. Connect to a public host the task doesn't need. Expect a block.
8. If the rules match IP addresses, restart the container and confirm that the allowed hostnames are resolved at startup.